Anthropic's Prompt Engineering Interactive Tutorial is organized as 9 chapters and an appendix. Every chapter pairs a lesson with a set of exercises, and the appendix covers even more advanced methods. Learners are meant to take the chapters in order, and the README tells them to begin at `01_Basic Prompt Structure`. The tutorial, in anthropics/prompt-eng-interactive-tutorial on GitHub, is no longer maintained.